**Q: patient/, user/, system/ in SMART on FHIR: which prefix for which app?**

The prefix follows the kind of app, and each of the three scope types depends on a different context. The `smart-auth.md` reference in the `fhir-developer` skill of Anthropic's Claude for Healthcare plugin assigns them this way.

Patient-facing apps use `patient/` scopes, which require a `patient` launch context, meaning the launch has identified the current patient. Provider-facing apps use `user/` scopes, which depend on the user's access permissions. Backend services use `system/` scopes, which depend on a pre-configured policy.

As an illustration, `patient/Patient.rs` reads and searches Patient for the current patient context, `user/Encounter.cruds` covers Encounters that the user can access, and `system/*.rs` gives a backend service read and search on all resources.